**I run an MCP server that the Claude API calls, and its spans land in a separate trace. How do I get them to appear beneath the API's spans?**

Use the trace context that the Claude API passes to you. In MCP (Model Context Protocol) requests such as `tools/call`, the API puts a W3C `traceparent` value in `params._meta`. Read it from there and use it as the parent context for the OpenTelemetry spans that your server creates.

For a `tools/call` request, the `traceparent` references the API's MCP client span, so your server's spans nest under that span. This applies to servers connected through the Messages API's MCP connector or the Managed Agents MCP connector.